# Calls Out and Events Back: Two Directions in the Zoom Plugin's Android Design

The Android architecture in the Video SDK skill of the partner-built Zoom plugin, part of Anthropic's knowledge-work-plugins GitHub repository, handles traffic to the Zoom Video SDK differently from traffic coming out of it. Each direction has its own rule in the plugin's design guidance.

| | Toward the SDK | Away from the SDK |
|---|---|---|
| What travels | SDK calls | Participant and media events |
| App component involved | Session controller or ViewModel | Android UI layer |
| Guidance | "Keep SDK calls in a session controller or ViewModel boundary." | "Drive UI from SDK event streams to avoid stale participant state." |

For calls going toward the SDK, the rule is about location. The session controller, or ViewModel, is the component between the UI and the SDK, and the plugin advises that Zoom Video SDK calls stay inside it.

For information coming back, the architecture has the Zoom Video SDK emitting participant and media events, which flow to the Android UI layer. The matching rule is about what the UI relies on: it should take its updates from these event streams. The plugin attaches a reason to this rule, which is to prevent the UI from holding participant state that has gone stale.

A developer deciding where new code belongs can use the direction as the test. Code that invokes the Zoom Video SDK goes inside the controller boundary, while UI that shows participants is driven by the events the SDK emits.